**Q: How do I see which Claude models I can use through the API? And can I look up just one?**

The beta Models API on the Claude platform has two endpoints for this, and both use the HTTP GET method.

```
GET /v1/models
GET /v1/models/{model_id}
```

The first, called List Models, returns the available models. The second, called Get a Model, retrieves one specific model, and you replace `{model_id}` in the path with the ID of the model you want. Call `/v1/models` when you need an overview of what is available, and call `/v1/models/{model_id}` when you already know which model you care about and only want that one.